**Proxy URL in hand, `anthropic` installed. Where does the URL go?**

It goes to `DefaultHttpxClient`, which you import from `anthropic` and hand to the client as `http_client`:

```python
from anthropic import Anthropic, DefaultHttpxClient

client = Anthropic(
    http_client=DefaultHttpxClient(proxy="http://my.test.proxy.example.com"),
)
```

Replace the sample address with your own, and the Anthropic Python SDK sends its Claude API traffic through that proxy. `DefaultHttpxClient` is the class to choose because it keeps the SDK's default timeouts and connection limits. Avoid substituting a raw `httpx2.Client`, and never use a client from the `httpx` package. The async equivalent is `DefaultAsyncHttpxClient`.